**How environment routes map to IAM actions on Claude Platform on AWS**

Claude Platform on AWS controls access through AWS IAM, and each API route belongs to an action in the `aws-external-anthropic` namespace. The routes under `/v1/environments` are divided among seven actions.

Five of them manage the environment object, one route each:

| Action | Route |
| --- | --- |
| `CreateEnvironment` | `POST /v1/environments` |
| `ListEnvironments` | `GET /v1/environments` |
| `UpdateEnvironment` | `POST /v1/environments/{id}` |
| `ArchiveEnvironment` | `POST /v1/environments/{id}/archive` |
| `DeleteEnvironment` | `DELETE /v1/environments/{id}` |

The sixth, `GetEnvironment`, is the read action for an environment and its work items. It covers `GET /v1/environments/{id}`, the work listing at `GET /v1/environments/{id}/work`, a single item at `GET /v1/environments/{id}/work/{work_id}`, and `GET /v1/environments/{id}/work/stats`.

The seventh, `ProcessEnvironmentWork`, exists for self-hosted sandbox workers. It lets such a worker poll for work items, acknowledge them, send heartbeats, stop them, and post results. Its routes are:

```text
GET  /v1/environments/{id}/work/poll
POST /v1/environments/{id}/work/{work_id}
POST /v1/environments/{id}/work/{work_id}/ack
POST /v1/environments/{id}/work/{work_id}/heartbeat
POST /v1/environments/{id}/work/{work_id}/stop
```

The poll route deserves attention. It uses the HTTP method `GET`, yet it belongs to `ProcessEnvironmentWork` rather than `GetEnvironment`, so permission to view work items and their stats is separate from permission to poll for them.

Only principals that run self-hosted environment workers should hold `ProcessEnvironmentWork`. The managed policy `AnthropicSelfHostedEnvironmentAccess` includes the action.